**`product` is not a grouping or filtering dimension**

`product` is returned in rows of the Claude API's beta Get Project Usage endpoint (`GET /v1/organizations/analytics/projects`), where it names the product that a project's usage bills under. It cannot be used as a dimension in `group_by[]` or `filter[]` on this endpoint. `group_by[]` supports only `rbac_group_id` and `user_id`, while `filter[]` supports `project_id`, `rbac_group_id` and `user_id`. An unsupported dimension returns 400. The endpoint is available to Claude Enterprise organizations with a `read:analytics` API key.